Adding the CA to the tunnel comes before supplying it to setup in most cases of `the CA that you supply is not usable` that need a new certificate authority (CA). This order applies to a Claude Enterprise MCP tunnel whenever the reason is something other than the CA being unable to issue a server certificate for its full 90 days. On a first install, repeat **Your own CA** in the Helm or Docker Compose certificate setup, using the new CA.